A developer at a hotel chain is setting up a nightly job that looks up the company's plugins and assigns them to the front-desk team's Claude setup in Slack. He is filing a request for credentials and must say exactly what the job needs.

The job manages the plugins of a Claude Tag Bundle, the object that gives Claude tools in attached Slack channels and workspaces. It runs on the Claude Tag API, in beta for Claude Enterprise organizations only. Beyond that API's general prerequisites, the request should name an Enterprise Admin API key, stored in `ANTHROPIC_API_KEY`, with three scopes:

- `read:claude_tag` reads the Bundle's plugins.
- `write:claude_tag` changes them.
- `read:plugins` finds the organization's plugin IDs.

He also needs the Bundle's ID, which carries the prefix `capp_`, as in `capp_011CZkZjLP1cWxj5EtMmdgbq`.